**Changing a spend limit or reading request metadata: the role involved**

Adjusting spend limits on Claude Platform on AWS, at the organization level or per workspace, is a settings change that happens outside IAM. Looking at request metadata on the Claude Console **Logs** page likewise bypasses IAM action checks. Both abilities come with a Claude Console session in the Admin role, and they go past the usage, cost and rate limit views that the Developer role also has. A tight IAM policy on an Admin user is therefore not a full limit on that session.